**I always figured reasoning and tool calling were an either/or choice on the Claude API. Do I have to drop thinking to give Claude tools?**

No, they work together. Thinking (Claude's reasoning before it answers) can be used in a tool loop, the series of requests in which an app works through Claude's tool calls. Running that loop involves sending thinking blocks back to the API. The Thinking with tool use reference describes which blocks to send back, changes during a turn, tool choice, and where thinking appears: https://platform.claude.com/docs/en/build-with-claude/thinking/reference/tool-use.

For budgeting, each request of a tool loop has its own `max_tokens`, which caps thinking and text together. A task budget tells Claude how many tokens the whole agent loop has, but it's a target and not a cap.